**`managed-agents-2026-04-01` when retrieving a vault credential**

`managed-agents-2026-04-01` is the `anthropic-beta` value that Anthropic's example requests send to Retrieve a Credential, the Claude API beta endpoint that fetches one credential from a vault. It is paired with the version `2026-10-21`. The same two curl header lines appear in the examples for the Claude API, Claude Platform on AWS and Google Cloud (Anthropic managed):

```bash
-H 'anthropic-version: 2026-10-21' \
-H 'anthropic-beta: managed-agents-2026-04-01' \
```